Dictation in Claude turns what you say into text, so you can enter a prompt by speaking instead of typing it. Voice mode is a different feature: a full two-way conversation in which you talk to Claude and Claude replies aloud. The difference lies in direction, since dictation handles your input while voice mode also covers Claude's spoken answer.